Keeping track of live deals, their milestones, and their action items is the job of a command that needs no argument, `/deal-tracker`. Drafting bid instructions and process correspondence is the job of one that needs a deal named after it, `/process-letter [deal]`. Anthropic includes both in the Investment Banking Plugin, published in its anthropics/financial-services repository on GitHub.